**Q: Got an XLSX of campaign results. How do I get it into Claude?**

There are two ways to attach it in a Claude chat. Click the (+) button in the chat bar and browse to the file, or drag the file and drop it into the chat box area. For a campaign performance analysis, upload any data that relates to how the campaigns performed, such as a spreadsheet of impressions, clicks, conversions and spend by channel. That data is the required context for the task.